# Annotated terminal session: new CA for a `serverCertSecret` tunnel on Helm

This session covers one Kubernetes cluster of an MCP tunnel in Claude Enterprise. The Helm values set `serverCertSecret`, meaning that the team supplied its own server certificate, and the install uses the name `mcp-tunnel`. The certificate authority (CA) is about to be replaced, and preparation is complete.

**Note 1.** The operator changes to the directory containing the outgoing CA's `ca.crt`, having confirmed that this CA is the one that signed the deployed `tls.crt`.

```bash
openssl x509 -in ca.crt -noout -fingerprint -sha256 | cut -d= -f2 | tr -d : | tr A-F a-f
```

The printed SHA-256 fingerprint goes into the team's records.

**Note 2.** Away from this terminal, the new CA is created and an Owner adds it to the tunnel. The operator then renews the server certificate from the new CA and checks it with the new `ca.crt`. The renewal is required on every install, so the team's second cluster gets the same treatment.

**Note 3.** To end service of the old certificate, the operator restarts the deployment.

```bash
kubectl -n mcp-tunnel rollout restart deployment/mcp-tunnel
```

**Note 4.** The pod list decides whether the step is complete.

```bash
kubectl -n mcp-tunnel get pods -l app.kubernetes.io/component=gateway
```

On the first run, an old pod still appears, so the operator waits. The step closes when the rollout has ended and the list has no old pod. Notes 3 and 4 are repeated in the second cluster.

**Note 5.** With both installs serving the new certificate, the operator tests the tunnel with a tool call. The test passes, and the operator sends the fingerprint from note 1 to an Owner, who revokes the matching CA under **Certificates**.